**payroll-prep: a clock-in with no clock-out**

In Anthropic's Small Business plugin, the payroll-prep skill tells Claude what to do with an incomplete timesheet row. When a row has an in time and no out time, its hours are recorded as unknown, not estimated. The skill's worked example includes such a case: a crew member named Marcus has a 6:40 AM in and no out, and the intake report lists it as a shift with no clock-out.